**Using the same AWS role in more Claude Tag channels**

An admin who tries to connect an AWS role a second time in Claude Tag sees "This role is already connected in the bundle `<bundle>`.", and a repeated token endpoint gives "This token endpoint is already connected in the bundle `<bundle>`." The way to cover additional channels is to apply the named bundle more widely. If the role belongs elsewhere, delete it from that bundle, reconnect it through its own dialog, and select the new bundle there. Both messages enforce the **Federated agent access** rule of a single bundle per AWS role or token endpoint.